A product manager at a fitness startup asks Claude two things in one afternoon. Her question about usage numbers brings up a dashboard from Amplitude, which she has connected. Her request for a diagram of the team's release process brings up a picture that Claude drew itself. She wants to know what decides which one she gets.

Claude chooses based on whether a connected service can handle the request. When a connected service offers an interactive interface that handles it, like an MCP app (an interactive app powered by MCP Apps, the open-source extension to the Model Context Protocol), Claude uses that interface. Amplitude's interactive connector covers analytics dashboards, so it answered the first question. Custom visuals, which are diagrams, charts and simple interactive elements that Claude builds from scratch, fill the gaps when no connector interface fits, as with the release diagram.